A data analyst who is new to Claude Code watches a colleague type a short word starting with a slash, after which a whole review begins. She asks whether this takes programming to set up.

What she saw was a slash command. The command-development skill in Anthropic's plugin-dev plugin defines one as a frequently used prompt written in a Markdown file, which Claude executes when the command is invoked during an interactive session. The file holds the prompt itself, so a simple one is ordinary text:

```markdown
Review this code for security vulnerabilities including:

- SQL injection
- XSS attacks
- Authentication bypass
- Insecure data handling
```

She writes the prompt once, saves it as a Markdown file, and invokes it by name in a session. Claude then carries out the prompt that the file contains.